Three external trends over a two-year horizon, each regulatory, technological, or demographic and each judged a tailwind or a headwind for the specific hypothesis: that is what a founder asks Claude to produce when testing market timing. Other signals come from what worked and what didn't in analogous markets, and from the words people use about the problem in subreddits and LinkedIn groups. These steps form the trend analysis advice in Anthropic's guide "The Founder's Playbook: Building an AI-Native Startup."